On a film production, the scheduling agent is meant to be the only one that edits call sheets. The developer assumed that a valid token addressed to the call sheet MCP server settled the matter.

It doesn't on self-hosted Claude Managed Agents. The server signs agent identity tokens, short-lived JWTs naming an agent, and the author of any agent can ask for one for that receiver's audience. A good signature and the right `aud` show only that some agent on the server is calling.

The receiver therefore needs an access rule that allows the `agent_id` claim, which holds the agent's ID in the API, such as `agent_011CYm1BLqPXpQRk5khsSXrs`. Requests without a matching rule are refused. If the scheduling agent hands call sheet edits to a subagent, the parent's rule won't cover it: each subagent needs a rule for its own ID.